**Project skills and user skills**

Some skills belong to a single repository, while others should follow a person into every project they open. Most agents that run locally handle both by scanning two scopes at minimum: project-level locations under the working directory for the first kind, and user-level locations under the home directory for the second. The scan takes place when a session starts up and loads each skill's metadata. This is discovery, the opening step of implementing Agent Skills support.